Eight embedding dimensions fit in one byte when each value is reduced to a single bit. Voyage AI returns embeddings in this bit-packed form as a list of 8-bit integers whose length is the real dimension divided by eight, so 512 dimensions would yield 64 integers. Code that reads the list should treat each integer as a group of bits, not as one dimension. On supported models, the `output_dtype` parameter has two values for this format: `binary`, which gives signed `int8` integers under the offset binary method, and `ubinary`, which gives unsigned `uint8` integers.